Sending `{"header": false}` as an update to a header-only secret would leave it with nowhere to be substituted, so Claude Managed Agents (beta) refuses with a 400. Create requests that disable both locations fail the same way. Passing `null` is not a way to say "unset" either: a `null` for `header`, for `body` or for the enclosing object also returns a 400, with the hint "omit the field instead". These checks apply to `injection_location` on environment variable vault credentials.